Quarterly revenue or diluted EPS, daily prices and market capitalization are each traced to a different S&P Capital IQ MCP function in the sample appendix citations. Revenue and EPS point to `get_financial_line_item_from_identifiers`, with `line_item='revenue'` or `line_item='diluted_eps'` and `period_type='quarterly'`. Daily prices point to `get_prices_from_identifiers` with `periodicity='day'`. Market cap points to `get_capitalization_from_identifiers` with `capitalization='market_cap'`. These samples show how raw data is cited in the earnings preview written by S&P Global's earnings-preview-single skill.